**What kind of app do I register in our identity provider for Claude Code gateway sign-in?**

*We already created a client for Claude Desktop. I'd love to reuse it and save a ticket.*

Register a new one. For company-account sign-in to an LLM gateway (Claude Code v2.1.347 or later), add Claude Code to your identity provider as a native or public client, then copy its client ID, which goes into the `clientId` field of the `inferenceIdpOidc` setting. Keep it distinct from the Claude Desktop registration you already have. With one client per app, you can switch off sign-in for Claude Code without touching Claude Desktop, and the other way around.